An interactive visual built by Claude in a Claude.ai chat suits a specific kind of learner: one who can work a formula correctly but cannot predict how the answer will move when a value changes. Regression and probability are typical subjects. The learner handles the inputs directly, for instance by moving a point and watching what changes, and develops a feel for the formula that way. It is quick enough to do in the middle of a study session.